The `audit-support` skill, which Anthropic ships in its finance plugin for SOX 404 compliance work, assigns key assertions to accounts payable and accrued liabilities in its table of relevant assertions by account type. Accounts payable has completeness, accuracy and existence. Accrued liabilities have completeness, valuation and accuracy. Identifying relevant assertions like these is part of scoping, the first of the skill's six assessment steps.